`2026-10-21` is the API version that newer Anthropic SDK and `ant` CLI releases send by default. On it, a set of Admin API and Claude Enterprise responses stop returning their old fields, and nothing in the response reports an error about the omission. The affected areas are RBAC groups, group members and roles, rate limits, API keys, and Claude Enterprise Analytics reports. Each old field has a replacement that code must read, for example `group.type` for `group_type` and `scope` for an API key's `workspace_id`.